Nine times longer between interruptions: that is the figure Anthropic gave in August 2026 for how long Claude works compared with Claude Code's previous default, measured across all Claude Code usage and attributed to sessions pausing less often. On safety, Anthropic said developers approving permission prompts manually caught fewer dangerous actions in internal evaluations than an automated classifier did, and that third-party red-teaming did not undo that performance. Both results concern auto mode, the Claude Code setting in which that classifier screens each agent action.